**MCP Authorization framework: which transports it covers**

The Authorization framework of the Model Context Protocol (MCP), specification 2026-07-28, is provided for use with HTTP. Implementations that use an HTTP-based transport SHOULD conform to it. Implementations that use the STDIO transport SHOULD NOT follow it, and they retrieve credentials from the environment instead. Beyond these two cases, MCP clients and servers MAY negotiate their own custom authentication and authorization strategies.